Half of a tool call or half of Claude's thinking is not something a recovery request can build on. If a Messages API stream dies in the middle of either, that block has no partial recovery, and the application resumes from the latest text it received. A single message may hold several content blocks, so the type matters: the resumable one is the most recent `text` block, while `tool_use` and `thinking` blocks are not partially recoverable. With structured outputs or strict tools, nothing partial is kept and the request is repeated.